An inventory software vendor deploys its product into whichever cloud each customer already uses. The product depends on Claude returning stock counts in a fixed JSON shape, and the lead developer is considering a prompt-and-retry fallback in case some clouds lack the capability.

Structured outputs, which make Claude's responses follow a schema, have stable status on each of these platforms:

- Claude API
- Amazon Bedrock
- Amazon Bedrock (bedrock-runtime)
- Claude Platform on AWS
- Claude Models on Google Cloud (Anthropic managed)
- Claude Models on Google Cloud (Google managed)
- Microsoft Foundry

That list includes options on AWS, Google Cloud and Microsoft, with both the Anthropic managed and Google managed variants on Google Cloud. For customers on any of these platforms, the vendor can design around schema-shaped responses, using a model that supports structured outputs, such as claude-opus-5-6.